**I'm new to the TypeScript Agent SDK. When Claude runs a tool, my UI just sits there. Is there some event that says the tool is still going?**

Yes: `SDKToolProgressMessage`. It is emitted periodically while a tool executes, and you recognize it by `type: "tool_progress"`. Every such message has `tool_use_id`, `tool_name`, `parent_tool_use_id` (a string or `null`), `elapsed_time_seconds`, `uuid` and `session_id`. Four more fields are optional: `task_id`, `heartbeat`, `subagent_type` and `subagent_retry`, and the last three need Agent SDK v0.3.214 or later. The tool name and elapsed time are enough for a simple status line:

```typescript
import { query } from "@anthropic-ai/claude-agent-sdk";

for await (const message of query({ prompt: "Hello" })) {
  if (message.type === "tool_progress") {
    console.log(message.tool_name, message.elapsed_time_seconds);
  }
}
```